Whenever a dive shop's training-quiz app needs a new course manual uploaded or a batch of questions submitted, the junior developer messages the project administrator and waits. He holds `roles/claude.viewer` and assumes those jobs need the top role.

They need less than that. The app uses Claude Models on Google Cloud (Anthropic managed), where predefined IAM roles granted on the Google Cloud project control access. Managing batches, files, skills and Claude Managed Agents resources falls under creating and changing workspace resources. `roles/claude.user` allows that, and `roles/claude.admin` does too, because it includes everything the user role has. His current role, `roles/claude.viewer`, is read-only, so it can `get` and `list` those resources but can't create or change them.

Granting him `roles/claude.user` on the project ends the waiting. It won't let him open the Claude Console, which takes `roles/claude.admin`.